Franchise owners of an escape-room brand each run their own Claude organization under one parent, and a developer is building a comparison grid with one row per security item. His first data model makes "current setting" and "recommended setting" mandatory for every row and invents a separate key for each franchise.

Security posture in claude.ai calls each item a control: one recommended setting or practice, such as single sign-on. Every control has a display name and an identifier, and the identifier (`sso_enabled`, for example) is identical in all organizations, so it works as the row key. The Compliance API endpoint returns these as `display_name` and `id`. A current value (`current_value`) and a recommended value (`desired_state`) are things a control can have, so the model should make both optional. An information-only control such as `allowed_invite_domains` has no recommended value at all.